**A skill that never fired**

Priya builds a report generator with the Claude Agent SDK for Python. One skill in her list never seemed to activate, and nothing complained. Her configuration looked like this:

```python
options = ClaudeAgentOptions(skills=["/quarterly-report"])
```

The leading slash was the cause. Before version 0.2.129, a skill name with a leading `/` or leading whitespace built a rule that could never match, so the skill was silently disabled.

Version 0.2.129 introduced a breaking change that exposes such mistakes. Names in `ClaudeAgentOptions.skills` raise `ValueError` at connect time if they contain parentheses, commas, control characters, wildcards (`*`, `:*`), a leading `/`, surrounding whitespace or surrogate code points. After upgrading, Priya got the error on connecting and corrected the entry to `skills=["quarterly-report"]`.